**Q: If I attach Anthropic's PowerPoint Skill and my own Skill to one Claude API request, how are their folders named in the sandbox?**

Both folders take the Skill's name. Agent Skills listed in the Messages API `container` parameter are copied into the code execution container under the pattern `/skills/{skill-name}/`.

Anthropic's PowerPoint Skill lands at `/skills/pptx/`. A custom Skill's directory uses the `name` from the YAML frontmatter of its `SKILL.md`, so a Skill with `name: brand-guidelines` lands at `/skills/brand-guidelines/`.

The `skill_01...` ID, such as `skill_01AbCdEfGhIjKlMnOpQrStUv`, isn't used as the directory name. That ID is the value you pass as `skill_id` in the request, while paths inside the container follow the name.